**`anthropic-workspace-id` on Claude Platform on AWS**

`anthropic-workspace-id` is the request header that specifies the workspace in the Claude Platform on AWS example of Create a Credential, the Managed Agents beta call that adds a credential to a vault. The curl command fills it from the `ANTHROPIC_AWS_WORKSPACE_ID` shell variable and sends it along with the SigV4 signing options to `https://aws-external-anthropic.$AWS_REGION.api.aws/v1/vaults/$VAULT_ID/credentials`.

```bash
-H "anthropic-workspace-id: $ANTHROPIC_AWS_WORKSPACE_ID"
```